**Q: I'm new to the Claude Agent SDK for Python and trying to find my way around the code. I assumed the interactive client and the one-off query call both live in `client.py`. Is that so?**

No, they are in separate files. According to the CLAUDE.md file of the anthropics/claude-agent-sdk-python repository, the main package is `src/claude_agent_sdk/`, and its files divide the work this way:

- `client.py` holds `ClaudeSDKClient`, which is for interactive sessions.
- `query.py` holds the one-shot query function.
- `types.py` holds the type definitions.

So a change to interactive sessions starts in `src/claude_agent_sdk/client.py`, a change to the one-shot call starts in `src/claude_agent_sdk/query.py`, and types are defined in `src/claude_agent_sdk/types.py`.